**List Slack Workspaces, then List Slack Channels**

List Slack Workspaces, called with `include_inherited` set to `true`, begins channel enumeration in an organization-wide Claude Tag audit. For each workspace it returns, call List Slack Channels with the same flag. Identify the workspace by Slack's own ID, found in `slack.workspace_id` and looking like `T01ABCD2EFG`; the `slws_` ID is the wrong one here. Read both lists through their last page. The Claude Tag API is in beta and serves Claude Enterprise organizations only.